**Responding to `Not published: that file is on a network share`**

When Claude Code's Artifact tool returns this refusal, you don't have to act unless that exact file matters. The message itself ends with `Publish a file from this session's folders instead.`, which tells Claude to use a file from the session's own folders. If the artifact has to come from the specific file on the share, copy that file into a folder on a local disk, then ask Claude to publish again.